Check which Docker network your MCP servers use before you plan a change to a Claude Enterprise MCP tunnel on a Docker Compose host. Servers that sit on the network of the running Compose project mean that the change must be deployed with a gap. The cause is that a newly started Compose project receives its own network instead of sharing the first one. Starting such a project alongside the first is exactly what the no-gap change method does, so it can't be used with servers that are set up this way.